**`.type` on a Claude API exception won't compile in Java**

*I copied the idea from our PHP backend, where `.type` gives the error name. Does the Java SDK just lack it?*

Java has it under a different accessor. The value is the Claude API error type string, such as `"rate_limit_error"` or `"authentication_error"`, and each SDK language reads it in its own way:

| SDK | Accessor |
|---|---|
| Python | `.type` |
| TypeScript | `.type` |
| Ruby | `.type` |
| PHP | `.type` |
| Java | `.errorType()` |
| Go | `.Type()` |

Call `.errorType()` on the Java exception. Should you port the same logic to Go later, unwrap the error into an `*anthropic.Error` with `errors.As` and call `.Type()`, with a capital T and parentheses.